**Support thread: "My conversation broke after another team updated their MCP server"**

**Developer:** Our assistant runs on Claude Sonnet 5.6 through the Claude API. It uses the MCP connector, with beta `mcp-client-2025-11-20`, to call tools on a remote MCP server. The server's owners added a tool at noon, and a chat that was open then got a 400 on its next message. We never touched the stored history.

**Responder:** The model sees it differently. On Claude Opus 5.6, Claude Sonnet 5.6, Claude Fable 5.2 and Claude Mythos 5.2, a change to a server's tools counts as a history edit, so the following request can fail with a 400. The remedy for multi-turn code is to pin the tool list.

**Developer:** Which setting does that?

**Responder:** A different beta flag. Send `mcp-client-2026-09-15` in place of `mcp-client-2025-11-20`. It has to be on every request, not just the opening one. It is available on the Claude API, which you use, and on Claude Models on Google Cloud (Anthropic managed).

**Developer:** After the swap, responses contain blocks called `mcp_tool_listing`. Our storage layer keeps only text. Can it discard them?

**Responder:** No. Under that beta, each assistant message must return to the API unchanged, and the `mcp_tool_listing` blocks are part of it. Store the whole message.

**Developer:** Our display code also started misbehaving. It reads `content[0]`.

**Responder:** Code that reads `content[0]` must skip `mcp_tool_listing` blocks. Skip them when reading, and keep them in what you send back.